**Where are the workspace methods in the Anthropic SDK? I'm in Go, and every snippet I find is Python.**

The Admin API endpoints for managing Claude Platform workspaces sit under `client.organization.workspaces` in the Anthropic SDKs, which is the form you've seen in Python. Some languages spell the path differently:

| Language | Accessor |
|---|---|
| C#, Go | `client.Organization.Workspaces` |
| Java, Rust | `client.organization().workspaces()` |
| PHP | `$client->organization->workspaces` |

In Go, start from `client.Organization.Workspaces`. Whichever language you use, the client needs Admin API credentials, such as a Console Admin API key or an access token with the `org:admin` scope. A key scoped to one workspace doesn't work for these endpoints.